**Q: I'm new to the anthropic-sdk-rust repo. CLAUDE.md has a heading, "Rules every client library shares", and it keeps saying "helper". Is that just any small utility function?**

No, the word has a narrower meaning there. Under "Rules every client library shares" in the CLAUDE.md file of Anthropic's anthropic-sdk-rust repository, a helper is "hand-written public code built on the generated client." It is written by hand rather than emitted by the generator, it is public, and it sits on top of the generated client code. The rules under that heading are about how a client library is designed, and they don't depend on the programming language. They cover public API and compatibility, options, and requests and responses, among other topics.